**Q: My cloud's metadata server asks for an audience when I request a token for Claude Platform MCP tunnel setup. Can I put anything there?**

No. The audience you ask for when minting the token must match the audience on your Workload Identity Federation rule. For MCP tunnels (research preview) installed with Docker Compose and programmatic access, the setup component reads `ANTHROPIC_IDENTITY_TOKEN`, which holds an OIDC JWT issued by the host's own identity provider. Getting that token involves three steps for your provider: register the issuer, set the federation rule's subject, and mint the token. Check the rule's audience before the last step and request that same value. Once the JWT is in `ANTHROPIC_IDENTITY_TOKEN`, run `docker compose run --rm setup`.